**Q: Doesn't "beta" mean I have to wait until a Claude Platform feature joins the standard API before I can call it? I'd like to try on-demand compaction.**

There is no need to wait for that. Beta headers exist to give you access to experimental features and new model capabilities before they become part of the standard API. You opt in by sending the header that belongs to the feature.

On-demand compaction is a case in point. It lets your application ask Claude for a summary of the conversation, returned as a signed `compaction` block in place of a reply. The header that enables it is `compact-2026-09-04`. The beta covers select models only, and the model list depends on the platform, so confirm that your model is supported where you run it.